**I'm new to the Anthropic Python SDK and want to see which repositories belong to one of our Claude Tag bundles, then edit them. Where do I start?**

Start with the `repositories` sub-resource, which is in beta and sits at `client.beta.organization.claude_tag.bundles.repositories`. Pass the bundle's ID to `retrieve` to see the repositories, and pass it to `update`, along with your request parameters, to modify them.

```python
repos = client.beta.organization.claude_tag.bundles.repositories.retrieve(bundle_id)
repos = client.beta.organization.claude_tag.bundles.repositories.update(bundle_id, **params)
```

One URL serves both calls: /v1/organizations/claude_tag/bundles/{bundle_id}/repositories. The SDK sends GET for `retrieve` and POST for `update`, and either way the result is a `BetaClaudeTagBundleRepositories` object.